**Q: I'm a bench biologist who has barely touched AI. Is Claude Academy's science course pitched at someone like me, and how much time would it eat?**

It is aimed at you. AI Fluency for Scientists (beta) on Claude Academy is for working scientists in the life sciences, whether bench, computational or clinical, and it requires no AI experience. The course has 40 lessons and takes about 3 hours in total. Individual lessons run 2 to 7 minutes, and most are hands-on exercises that you carry out in Claude. Two things to know before you start: the course is in beta, and it does not award a completion badge.